An internal-only admin, meaning someone who administers just the organization where staff use Claude, can't link that organization for Enterprise Frontier Safeguards (EFS, in beta). That stays true even if the company's customers have EFS already. The link must come from a person who is an admin of both the internal organization and the one carrying customer traffic. After that, the internal admin can set up EFS in the Claude Console.